Missing values or corrupted data can leave NaN or Inf entries in the matrix handed to scvi-tools. The scvi-tools skill in Anthropic's bio-research plugin, in its troubleshooting guide, measures the damage with `np.isnan(X).sum()`, `np.isinf(X).sum()` and `(X < 0).sum()`, where `X` is a dense copy of `adata.X` if that matrix was sparse. Negative values are removed by `np.clip(X, 0, None)` and the result is stored as `adata.X = csr_matrix(X)`. The step before clipping, which turns NaN and both infinities into 0, is:

```python
X = np.nan_to_num(X, nan=0, posinf=0, neginf=0)
```